**What the Claude Code error `failed; blocking because onFailure is "block"` means**

When Claude tries a Bash command such as `ls` in Claude Code and the call is refused with `failed; blocking because onFailure is "block"`, a `PreToolUse` hook failed and its configuration says to block on failure. The wording `timed out` in place of `failed` means the hook hit its time limit. This error can be produced on purpose by leaving the hook's `node` script missing, which confirms the guard works. Removing the field changes the result: the absent script becomes a non-blocking error and the command executes. The field is `onFailure`, supported from v2.1.295.